The condense_part prompt of Anthropic's Clinical Trial Forecast skill gives Claude an ordered procedure for cutting a report part, and step 1 lists what to keep, untouched in substance. That list covers the headline numbers with their intervals and every table and figure that grounds a load-bearing step, meaning a step whose parameters top the ranking of the forecast's uncertainty. It also covers the "Anchored on / Model choice / Why not / Swing" bullets for those steps, the closing "What the model says" bullets if present, and every equation in an appendix.